**Context7: current library documentation for Claude Code**

Context7 is a third-party plugin for Claude Code. It sits in the `external_plugins/context7` folder of Anthropic's claude-plugins-official repository on GitHub, but Anthropic is not its maintainer. Upstash maintains it, and the upstash/context7 repository on GitHub holds its source code along with the full plugin, which includes skills, agents and commands.

The plugin's README describes the problem that Context7 is meant to address. AI coding assistants, it says, commonly suffer from outdated training data and from hallucinated APIs. Context7's answer, according to the README, is to fetch current documentation and code examples directly from source repositories instead of relying on stale knowledge.

The documentation reaches Claude Code through an MCP (Model Context Protocol) server that Context7 hosts remotely at `https://mcp.context7.com/mcp`. Since the plugin connects to that hosted server, it needs no local installation of Node.js, npm or npx.

In everyday use there is no special command to remember, because the plugin works automatically when a Claude Code user asks about libraries. The README gives three sample questions:

- "How do I set up authentication in Next.js 15?"
- "Show me React Server Components examples"
- "What's the Prisma syntax for relations?"

The claude-plugins-official repository carries a general warning that applies to Context7 as to other plugins: users should make sure they trust a plugin before installing, updating or using it, because Anthropic does not control what MCP servers, files or other software plugins include and cannot verify that they will work as intended or that they won't change.